**Bundle rules and limits in Claude Tag**

The Claude Tag Bundle rules and limits determine whether the Claude Tag API accepts or refuses a change to a Bundle. A Bundle is a named set of access to an organization's tools that can be attached to a Slack channel or workspace. The API, a beta open only to Claude Enterprise organizations, can change a Bundle's instructions, GitHub repositories, loaded plugins, service credentials and allowed or blocked domains, but acceptance of a given change isn't guaranteed.